**What the tres-asc845-swap-reprice-skill skips or flags**

The tres-asc845-swap-reprice-skill, in the TRES Finance plugin for Claude Code, does not reprice a transaction that has only outflows or only inflows, since such a transaction is not a complete swap. It treats manually priced legs differently: any subtransaction with `isManualFiatValue == true` has already been repriced by hand, so the skill flags it for the user to review.